**Q: In my C# app, 400, 401, 403 and 404 responses from the Claude API all get the same handling. Do I really need four catch blocks?**

One is enough. All 4xx exceptions in the Claude API C# SDK also inherit from `Anthropic4xxException`, so catching that class covers `AnthropicBadRequestException` (400), `AnthropicUnauthorizedException` (401), `AnthropicForbiddenException` (403), `AnthropicNotFoundException` (404) and `AnthropicUnprocessableEntityException` (422).

Remember that 429 is a 4xx status as well, so `AnthropicRateLimitException` inherits from `Anthropic4xxException` too. Rate limiting belongs in the retryable category, unlike those other statuses. Catch `AnthropicRateLimitException` first, then `Anthropic4xxException`, and finish with the base class `AnthropicApiException`.